When `steep check` fails in the anthropic-sdk-ruby repository after code begins using a new standard library, one cause is a stdlib that has no RBS signatures. New stdlibs are recorded in `manifest.yaml`, the Steepfile treats each entry as an RBS library to load, and one lacking signatures belongs in the Steepfile's exclusion list as well. New Ruby files need registering too, since nothing is autoloaded: they go, in dependency order, into the `require_relative` list in `lib/anthropic.rb`.